A language-tutoring app attaches worksheets to running Claude Managed Agents sessions. Its developer stored only the ID from each upload, and now needs a handle on the attachment itself so that a tutor can take a worksheet back out.

In Managed Agents, an attached file is a session resource, and each resource has an ID of its own. The Anthropic Java SDK's beta call `client.beta().sessions().resources().add(...)` returns the resource, and `resource.id()` reads that identifier:

```java
var resource = client.beta().sessions().resources().add(session.id(), ResourceAddParams.builder()
    .betaManagedAgentsFileResourceParams(BetaManagedAgentsFileResourceParams.builder()
        .fileId(file.id())
        .build())
    .build());
System.out.println(resource.id()); // "sesrsc_01ABC..."
```

Resource IDs begin with the prefix `sesrsc_`. The app should save this value beside the upload's `file.id()`, since `client.beta().sessions().resources().delete(...)` takes the resource ID as its first argument when detaching.